A progress update is one form that a pre-call note can take in a Claude API response. When `claude-opus-5-6`, running with adaptive thinking and tools, writes a note ahead of a tool call and that note is a progress update, it appears as thinking. Otherwise the note arrives as a text block, read from `block.text` in the Python SDK. An agent that displays these notes therefore has to look at both `"text"` and `"thinking"` blocks.